**Dictation or the Cloud tab fails and the log mentions an untrusted authority**

When voice dictation or the **Cloud** tab stops working in the Claude Code extension for VS Code, run **Claude Code: Show Logs** and read the extension log. A line containing `an authority that Claude Code does not trust` is one of the messages that appear when Claude Code hasn't been told to trust the certificate of your network's proxy. The cause is a proxy that inspects TLS traffic, and both features can keep failing until its certificate is trusted.